An assembly has shortened tomorrow's reading period, and a first-grade teacher must trim her phonics lesson without removing what makes it work. ELA plans from Anthropic's `k12-lesson-plan-creation` skill end with "If you adapt this lesson," the last section, placed after the exit ticket.

It names the 2–3 parts the lesson depends on, each given as the part itself in a noun phrase. Every part comes with a brief reason grounded in research: Science of Reading for K–2 phonics, and text complexity for grades 3–12. The list includes the lesson's central representation or routine along with a one-sentence why. Her phonics plan would give reasons from Science of Reading, while a colleague's seventh-grade plan would ground its reasons in text complexity.